# How to turn off auto mode in Claude Code for an organization

Auto mode is the Claude Code permission mode in which a classifier decides what to block and what to allow. An administrator who doesn't want developers using it can remove it with one key, `disableAutoMode`.

**1. Pick the file.** Claude Code reads the key from user settings (`~/.claude/settings.json`), project settings (`.claude/settings.json`), local settings (`.claude/settings.local.json`) and the managed settings that an organization deploys. Choose managed settings for an organization-wide rule, because users can't override the key there.

**2. Write the value.** The setting is a string, and its value is `"disable"`. It is unset until someone adds it.

```json
{
  "disableAutoMode": "disable"
}
```

**3. Nest it if you prefer.** The same key is accepted inside the `permissions` object as `permissions.disableAutoMode`:

```json
{
  "permissions": {
    "disableAutoMode": "disable"
  }
}
```

In that position it sits beside the other keys the object holds. These include the rule arrays `allow`, `ask` and `deny`, the directory keys `additionalDirectories`, `blockReadsOutsideWorkingDirectories` and `blockWritesOutsideWorkingDirectories`, and also `defaultMode`, `denyInsteadOfPrompting` and `disableBypassPermissionsMode`.

**4. Check the result.** Two things change. Pressing `Shift+Tab` to cycle through modes no longer offers auto mode. A session that would have opened in auto mode opens in `default` mode instead, and this holds for all three routes in: the `--permission-mode auto` flag, a settings file, and the built-in default. A developer who launches Claude Code with `--permission-mode auto` should therefore find the session in `default` mode.